A developer maintaining a travel itinerary planner wants to stop the agent from using one of its ways of handing work to other agents. He sets that option to null, assuming that null means off, and finds the option switched on.

In Claude Managed Agents (beta), a `null` inside the `multiagent` block means "reset this setting to its default." The block lets an agent pass work to subagents or use dynamic workflows, and with the `multiagent_20261001` type dynamic workflows are on unless disabled. Setting `workflows` to `null` therefore turns them on. This Python update does so:

```python
client.beta.agents.update(
    agent.id,
    multiagent={"type": "multiagent_20261001", "workflows": None},
)
```

A null is the right tool for returning one setting to its default. It was the wrong tool for the planner's goal, because the default for `workflows` is on.